**A beta that does nothing but still counts in matching**

A beta can be inert on a model and still be part of what fallback credit (beta) compares between a refused Claude request and its retry. Dropping it only on the retry makes the two lists differ, so it should be absent from the start. On models with a 1M-token context window, the beta to keep off both the original call and the credited retry is `context-1m-2025-08-07`.